**So I've fed the Brand Voice plugin our decks and call transcripts, and the guidelines are saved. What comes next? Does it just stop there?**

The guideline-generation skill in Tribe AI's Brand Voice plugin tells Claude to offer three next steps once the save is done:

1. Walk through the guidelines section by section.
2. Start creating content with the `/brand-voice:enforce-voice` command.
3. Resolve open questions.

Open questions are the ambiguities that couldn't be settled while the guidelines were being generated. The skill requires each one to include an agent recommendation, so resolving them is a matter of confirming or overriding that suggestion.